**Asking a question about a page instead of copying it**

When the goal is an answer and not a full transcript, the text block sent with an image can simply hold a question for Claude. A Claude Cookbook example using the Anthropic Python SDK paired a JPEG of a document page with this block:

```python
{"type": "text", "text": "Which is the most critical issue for live rep support?"}
```

The model, `claude-opus-5-5`, based its reply on a pyramid in the image that ranked issues by importance. Querying unstructured documents in this way is known as document QA, short for question answering.